# How a session gets its policy in the openshell-policy demo

In the anthropics/claude-quickstarts repository, the self-hosted sandbox demo `openshell/` runs each Managed Agents session in an NVIDIA OpenShell sandbox through a script called `on-work.sh`. The `openshell-policy/` demo extends it, and requires it to work first. Its `start.sh` runs that same script with `ON_WORK_HOOK=openshell-policy/dispatcher/hook.sh`, so a hook decides the policy of every session.

The hook chooses a named profile, such as the demo's `hello`, from the operator's map of environments. An operator adds an entry with `agentpolicy environment set env_... <profile>`. By design, metadata on a session or an agent never selects a profile, and an unmapped environment produces `no profile for environment env_...; refusing`.

Profiles are proved inside a signed boundary called the ceiling. The ceiling does not govern web tools, MCP servers or sub-agents, which reach the network outside the sandbox, so the dispatcher refuses an agent that has them. The remedies are turning them off or, if the user accepts that, setting `profiles.<name>.outside_routes: true`. When `profiles.<name>.agents` is set, an agent missing from that list is refused too.

Existing sandboxes are checked before reuse. One that was reused or stopped and no longer proves inside the ceiling, or that a stop locked down, gets replaced. The new sandbox starts from a freshly proved policy and an empty `/workspace`, and this is expected.

Sometimes the check, `verify-sandbox`, reaches no verdict. It then keeps the sandbox and runs nothing. A result of `error` or `inconclusive` means `openshell-prover` is missing from PATH or timed out. A result of `unsupported` means the sandbox holds a rule that cannot be proved, most often one approved by hand, which is removed with `openshell policy update` or by deleting the sandbox and losing its `/workspace`.